**Questions and answers: MCP servers and plugins in Claude Code 2.1.349**

**What is new for MCP servers, the servers whose tools Claude calls?**
Claude Code can now subscribe to events from them. The feature is a beta, you have to opt in, and it covers the Pro, Max and Ultra plans. Its documentation is at https://code.claude.com/docs/en/mcp.

**What happens if a server wants authentication in the middle of a tool call?**
Claude Code shows a sign-in prompt. This applies to an MCP server and to a claude.ai connector.

**Which plugin now comes built in?**
It is called Claude Platform, and it searches the Claude API docs as you build. Pro, Max and Ultra users get it in interactive terminal sessions. To switch it off, open `/plugin`.

**Why did a plugin listed by my project stop loading?**
A project can list plugins in `enabledPlugins` and declare marketplaces in `extraKnownMarketplaces`. Interactive sessions no longer load uninstalled plugins from the project's `enabledPlugins` when its `extraKnownMarketplaces` are set up. Install the plugins, or run `/reload-plugins`.

**Why was a plugin from my own list not downloaded at startup?**
Startup stopped downloading a plugin from your own `enabledPlugins` in two cases. One is when only the project declares the plugin's marketplace, and the other is when the project sets custom environment variables. Install it yourself with `claude plugin install`.